**Decision guide: which authentication variable does Claude Code need?**

Start from the kind of credential or identity you have.

**You have an Anthropic profile.** Set `ANTHROPIC_PROFILE` to the name of the profile that Claude Code should authenticate with. Profiles come, for example, from running `ant auth login` or from signing in to a Console account without an API key.

```bash
export ANTHROPIC_PROFILE="<profile-name>"
claude
```

**You use Workload Identity Federation.** Two variables belong together here: `ANTHROPIC_FEDERATION_RULE_ID` carries the federation rule ID and `ANTHROPIC_ORGANIZATION_ID` carries the organization ID. Set both.

```bash
export ANTHROPIC_FEDERATION_RULE_ID="<rule-id>"
export ANTHROPIC_ORGANIZATION_ID="<organization-id>"
```

When the federation rule is scoped to more than one workspace, also set `ANTHROPIC_WORKSPACE_ID` so that the token exchange knows which workspace to target.

**You reach Claude through Microsoft Foundry with an API key.** Put the key in `ANTHROPIC_FOUNDRY_API_KEY`.

**You reach Claude through Microsoft Foundry with a bearer token.** Put the token, such as a Microsoft Entra access token, in `ANTHROPIC_FOUNDRY_AUTH_TOKEN`. Claude Code sends it as the `Authorization: Bearer` header.

**You have more than one Foundry credential available.** The bearer token wins. `ANTHROPIC_FOUNDRY_AUTH_TOKEN` takes precedence over `ANTHROPIC_FOUNDRY_API_KEY` and over the Azure default credential chain, so leave it unset when you want either of the others to apply.

The `export` lines above are for macOS, Linux and WSL and last for the terminal session. In Windows PowerShell, the equivalent form is `$env:ANTHROPIC_PROFILE = "<profile-name>"`, and in Windows CMD it is `set ANTHROPIC_PROFILE=<profile-name>`.